Reading lists of example prompts hasn't helped Oluwaseun, a self-taught web developer who learns best by watching someone work. He also has no training budget. Claude Code in Action fits both constraints. It is a free course on Claude Academy (academy.claude.com), found at https://academy.claude.com/courses/claude-code-in-action.

The course gives video walkthroughs of the patterns behind the prompts in the Claude Code prompt library, which is a page of copy-paste prompts tagged by task and role. Those prompts share patterns such as pointing at an existing file as a reference, stating a measurable target, and pasting in the actual error or log. Oluwaseun can watch the course for the walkthroughs, then copy prompts from the library into Claude Code, swapping in his own file names and numbers before sending them.